# Design note: distributing a set of custom skills for Claude

**Context.** A team on an Enterprise plan wants Claude to file issues in its tracker and write release summaries in a consistent way. The tracker is reached through a connector, which supplies live data from that service. Custom skills, folders of `SKILL.md` instructions that load when a task matches, teach Claude the team's conventions.

**Decision 1: two skills.** Issue filing and summary writing are different workflows, and each gets its own skill. Focused skills combine better than a single large one, and Claude can draw on more than one within a conversation.

**Decision 2: how to hand them out.** There are two routes.

- *One skill by itself.* Team and Enterprise plans let you open a skill from your skills (claude.ai/customize/skills/yours) and use **Share** or **Publish to org**. These are the controls that a plugin also has. The summary skill stands alone and can go out this way.
- *A plugin.* When several skills, or a skill plus the connector it uses, should be installed together, you build a plugin containing them. The issue-filing skill and the tracker connector fit this route. A plugin submitted to the directory is checked by Anthropic before it is listed.

**Decision 3: testing the bundle.** The team writes eval cases and runs `claude plugin eval` from the Claude Code command line. It grades those cases for the whole plugin and compares against a run without the plugin.

**Constraint.** Recipients should be able to read what a skill does, so instructions and scripts are kept plain enough to review.